`source_project_id` is an optional field (string or null) on the `design_project_created` activity in the Claude Compliance API feed, `GET /v1/compliance/activities`. It identifies the existing Claude Design project from which the new one was made. The field applies when `creation_method` is "duplicate", "remix", or "template_from_project". For a project whose `creation_method` is "direct", it is unset.